**Q: We have an old SOAP service and a PostgreSQL database, neither with a ready-made connector. What do I have to give AnythingMCP so Claude can use them?**

For the SOAP service you paste its WSDL, and for the database you paste a connection string. AnythingMCP, a Claude marketplace plugin, then generates the tools, schemas and auth, according to its listing. It accepts five kinds of input when you bring your own API: an OpenAPI/Swagger URL, a WSDL, a GraphQL endpoint, a Postman collection or a database connection string. It works with REST, SOAP, GraphQL, PostgreSQL, MySQL and SQL Server, so both of your systems fall within what it supports.